**Q: Header fields for a claude-for-manufacturing floor layout?**

There are seven, and the floor layout contract in Anthropic's claude-for-manufacturing plugin marks all of them required: `Layout version`, `Contract version`, `Drawing`, `Aspect`, `Read`, `Zones` and `Confirmed by`. Between them they record versions, the drawing's provenance and proportions, how well it was read, the named areas, and who confirmed the layout. In the contract's worked example they appear above the machine table:

```
- **Layout version:** 1
- **Contract version:** 2
- **Drawing:** fairview-floor-plan.png, sha256 18c963f688f7, received 2026-11-10, 7 machines read, 1 unlabeled shape, legend used no
- **Aspect:** 1.60
- **Read:** clean
- **Zones:** Cell A (0.03,0.06,0.44,0.40); Cell B (0.53,0.06,0.44,0.40); Cell C (0.03,0.54,0.44,0.40); Cell D (0.53,0.54,0.44,0.40)
- **Confirmed by:** plant manager, 2026-11-10
```